# What the Datadog connector gives Claude Tag

Claude Tag reaches outside services through connectors, which an admin sets up with a credential for the service. The Datadog connector is meant for debugging: in any channel where it is on, Claude can query metrics, logs, and monitors. Claude does this with a credential of its own, so it is not borrowing the Datadog access of whichever person asked the question.

Two similar-sounding things are easy to confuse with this connector. It is not an MCP server, and it is not the personal claude.ai connector that an individual member might set up. It makes calls to Datadog's HTTP API.

Access to an API and knowledge of how to use it come from separate pieces. The connector supplies the access. The Datadog plugin, found in Anthropic's plugin marketplace, is what lets Claude know how to call the API, and the two should be used as a pair. When the connect form offers to include the plugin, the admin leaves that box selected. When it doesn't, the admin adds the plugin on the **Skills and plugins** tab of the Claude Tag admin settings.

The credential is applied by the Agent Proxy, which injects it at the network boundary, outside the sandbox.

What Claude can call is limited by path prefixes that the connector is created with. They cover Datadog's read and query routes:

- queries for metrics, logs, traces, and RUM
- monitors, downtimes, dashboards, and SLOs
- notebooks, events, hosts, and service definitions
- incident search

Datadog's routes for managing keys, users, integrations, and log configuration are outside those prefixes, so Claude can't call them through the connector as created.